**Q: The transcript isn't telling me enough about how my Claude Code hooks execute. I'd love to watch a log live, and ideally not restart the session I'm already in. Options?**

Execution details are in the debug log. To write it to a path you know, start Claude Code like this:

```bash
claude --debug-file /tmp/claude.log
```

Follow it from a second terminal:

```bash
tail -f /tmp/claude.log
```

A session that was started without the `--debug-file` flag can still be logged. Run `/debug` in the middle of the session to enable logging and find the path of the log file.